**Three places can set a Claude Code status line for us: the Enterprise Admin Console, the machine's managed settings, and the developer. Which one shows?**

The console's `statusLine` wins. It replaces the status line from the computer's Claude Code managed settings, and it shows in place of the developer's own. When the console sets no status line, the computer's status line shows instead. Versions before Claude Code 2.1.337 are an exception: there, the computer's status line doesn't show even if the console sets none. A console-delivered `statusLine` needs Claude Code 2.1.336 or later, since earlier versions ignore it. The VS Code panel has no status line, so check the result in the terminal.